Running Claude Mythos Preview with compaction (beta summarizing of older context) narrows the platform choice to one. That platform covers it through the Messages API and through Managed Agents, alongside Claude Mythos 5, 5.1 and 5.2; Claude Fable 5, 5.1 and 5.2; Claude Haiku 5.5; Claude Sonnet 4.6, 5, 5.5 and 5.6; and Claude Opus 4.6, 4.7, 4.8, 5, 5.5 and 5.6. Claude Haiku 4.5 joins for Managed Agents only. The platform in question is the Claude API.